**Q: I've got a pile of prompts and tool descriptions written for earlier Claude models. Does Claude Code have anything that spots the outdated bits, or do I need to comb through them by hand?**

There is a tool for it. Claude Code 2.1.221 (August 4, 2026) added a subcommand named `prompt-audit` to the `claude-api` skill. It audits your text for patterns that were written for older models, and it covers both of the things you mention: prompts and tool descriptions. Look for it under the `claude-api` skill, since `prompt-audit` was added as a subcommand of that skill. You need version 2.1.221 or later, which you can confirm with `claude --version`.